Ingrid ships an internal tool that launches Claude Code sessions and passes down her team's rules. On her test machine the rules take hold. On colleagues' laptops, where the IT department has deployed its own configuration, they have no effect.

She is using the `managedSettings` option of `query()` in the TypeScript Agent SDK. It takes a `Settings` object of policy-tier settings that the host process supplies to the spawned session. On machines with admin-deployed managed settings, Claude Code ignores that object unless the admin's highest-priority managed source sets `parentSettingsBehavior: 'merge'`. The fix is on the admin's side, so Ingrid has to ask IT for that setting.

Two limits remain. Claude Code never merges her settings while a `policyHelper` supplies managed settings. Values that do merge pass through a restrictive-only filter. Separately, a host that sets `CLAUDE_CODE_PROVIDER_MANAGED_BY_HOST` has three specific keys read straight from its payload.